"Claude Cowork in an Hour: Where do I start?" is an Anthropic webinar that gives viewers a quick framework for picking their next task. The framework covers what is worth handing off to Claude Cowork, what is faster to do oneself, and how to tell the difference before starting. The webinar also offers one question for users to ask themselves before they begin any task, with the aim that Claude Cowork becomes the default instead of the afterthought.